Wen is a backend engineer whose team keeps debating how their Model Context Protocol (MCP) client and server should exchange messages. She has been piecing together answers from chat threads and wants one ordered set of lessons to send to her colleagues.

The "Transports and communication" section of the Claude Academy course "Model Context Protocol: Advanced Topics" addresses that subject. Its lessons appear in this order: "JSON message types", "The STDIO transport", "The StreamableHTTP transport", "StreamableHTTP in depth", and "State and the StreamableHTTP transport". One lesson deals with message types, one with STDIO, and three with StreamableHTTP. A teammate curious about STDIO can open "The STDIO transport", while Wen, whose question concerns state, can work through the three StreamableHTTP lessons and finish with "State and the StreamableHTTP transport".